Starting the cloud account link from AWS is the required route for two things when using Claude on Amazon Bedrock: zero data retention (ZDR) and Enterprise Frontier Safeguards (EFS). The next step depends on the goal. For ZDR for a company's own use, the Anthropic account team explains how to begin. Offering ZDR to end customers follows the procedure Set up ZDR for your end customers, while EFS follows a separate one named Enterprise Frontier Safeguards on Amazon Bedrock.